**Whose examples are in Anthropic's Claude Cowork deployment guide? I'm wondering whether they'd be relevant to a company in a different industry.**

The guide, announced on April 29, 2026, draws on two groups. One is Anthropic itself: it describes how the company's finance, legal, sales and product teams use Cowork in production. The other is customers, with stories from Thomson Reuters, Zapier and Jamf. On relevance, Anthropic acknowledges that many of the examples come from its own teams and customers, but it says the patterns and lessons learned are "broadly applicable across industries and companies." That is Anthropic's own assessment of how well the material on deploying Claude Cowork transfers to other organizations.